Expected edge cases are the scenarios in which a Claude ticket router might misclassify a support ticket. Three common ones are customers making implicit requests, customers expressing dissatisfaction so that emotion overshadows intent, and tickets presenting multiple issues at once. Others might be unique to a given business. For each, consider adding explicit instructions or examples to the prompt that show how Claude should handle it.